**Q: What comes after the competitor profiles in a brief from the marketing plugin's competitive-brief skill?**

Five more numbered parts follow. The competitive-brief skill in Anthropic's knowledge-work-plugins repository opens its brief with 1. Executive Summary and 2. Competitor Profiles, then continues in this order:

3. Messaging Comparison Matrix
4. Content Gap Analysis
5. Opportunities
6. Threats
7. Recommended Actions

The matrix compares companies on points such as primary tagline and target buyer. The gap analysis looks at topics, formats and keywords. Opportunities and Threats set out where you could gain ground and where you are vulnerable. Recommended Actions closes the seven-part structure with 3-5 specific, actionable recommendations based on the analysis.